Debugging a broken embedded Zoom meeting in a web app can start with a few questions. Was the Video SDK used where Meeting SDK Component View belongs? Does a backend generate the signature? If the meeting is outside the app account, are the OBF/ZAK requirements met? If higher-end web meeting features are expected, are the SharedArrayBuffer headers present? These four, together with the `password` versus `passWord` field name, are the common failure points named in the Zoom plugin's "Custom Meeting UI (Web)" guide in anthropics/knowledge-work-plugins.